# Code review: a wrapper script for a non-interactive Claude Code run

The script under review launches Claude Code v2.1.323 or later in non-interactive mode (`claude -p`). It uses a remote MCP server with OAuth sign-in and a slow-starting stdio MCP server that a plugin provides.

```bash
export MCP_SDK_GENERATION=v1
export MCP_TIMEOUT=120
claude -p "Summarize the open issues"
```

**Line 1: test without it, then delete it.** On these versions, `MCP_SDK_GENERATION=v1` puts the v2 MCP client runtime into compatibility mode, with the older handshake and looser sign-in checks. An OAuth sign-in then carries on even if the authorization response names the wrong issuer, or omits the issuer that the server's metadata says it will send. Token requests can also reach a plain `http://` endpoint outside `localhost`, `*.localhost`, `127.0.0.1`, and `::1`. The result is that a sign-in can finish in the middle of an authorization server mix-up attack and credentials can cross the network unencrypted. Keep the line only for as long as a server fails without it.

**Line 2: wrong unit.** `MCP_TIMEOUT` is the variable to raise when a server times out while starting, but its value is in milliseconds. The author meant two minutes, which is `120000`.

**Line 3: plan for a failed start.** If the stdio server's first connection fails in a `claude -p` run, Claude carries on without that server's tools, and retrying means starting the run again. Because a plugin supplies this server, new runs skip the connection for 15 minutes after a failure, so an immediate rerun won't try it. In an Agent SDK session, the equivalent step is reconnecting the server from code.

Suggested version:

```bash
export MCP_TIMEOUT=120000
claude -p "Summarize the open issues"
```